Which vendors does an agency pay, and for what? A company selling to US state and local government can ask that from inside Claude and search line-by-line data on agency payments to vendors. The data type is called vendor spend, and using it takes a paid plan, since the free plan covers RFP search, signal search and limited contact lookups. Vendor spend comes from Civic IQ, listed in the Claude marketplace.